The Claude 4 Invite Contest, a referral drawing for four months of the Max plan, was limited by location. Existing Claude users had to be in the United States (excluding Florida, New York and Rhode Island), Argentina, Austria, Barbados, Bermuda, France, Germany, Ireland, Japan, Latvia, New Zealand, Serbia, South Africa, South Korea, Switzerland or the United Kingdom. Participants also needed to be at least 18 and on the Free, Pro or Max plan.